**Q: I spend my day in the Claude Desktop app. If I ask for something that involves a web form, do I have to go over to the browser and do that part myself?**

Not if Claude in Chrome is connected. This browser extension, available on paid plans (Pro, Max, Ultra, Team, and Enterprise), lets you control browser actions from Claude Desktop in Chat, Claude Cowork, and Claude Code. When a chat, task, or session touches a website, Claude can open the browser directly in Chrome and click, type, and fill out forms the way a person would. You don't need to switch windows.

Claude is acting on real websites for you, so the feature is still risky despite Anthropic's safety classifiers.